**Q: If I close my laptop lid during an SSH session in Claude Desktop, does Claude stop working?**

Generally no. In a Claude Desktop SSH remote session, the Claude Code engine, the process that carries out Claude's work, runs on the SSH host and not on your laptop. Claude can therefore keep working while the device sleeps, while the SSH link is down, or while Claude Desktop is closed.

There are exceptions. A running turn can be lost on a Linux host with a time limit, or on a host that ends a user's processes at logout. Tool calls that need an answer from Claude Desktop also wait or fail until the app is connected again.